**Q: Engineering labeled our release a "UI change," though it does add one new API call. The product-legal launch review skips security for UI changes, so we're clear, right?**

No. The Eight-Category Launch Review Framework in Anthropic's Product Counsel plugin (`product-legal`) auto-skips security only for a UI-only change with no backend, and it warns that a "UI change" adding a new API call is not UI-only. The category's key question is "New attack surface?", checked against new endpoints, new data at rest, new access paths and new auth requirements.

The framework also says security is "Not legal's call alone." The security team gets looped in, and legal's role is to ensure that the security review happened and that any findings are addressed.